Lower latency on tool calls is the goal when a developer wants the JSON input for a Claude tool to arrive with no server-side buffering. Claude Platform has a feature for that case, listed under tool use, which streams tool input JSON unbuffered. A developer already streaming Messages API responses who wants tool inputs sooner should look for it by name: fine-grained tool streaming.